The Gmail inbox traps guide in Anthropic's Small Business plugin tells skills how to treat emails containing authentication material, such as one-time passwords or reset links: classify them as handled and count them. A skill never quotes the subject, never quotes the snippet, never includes the body, and never follows or reproduces the link. If such mail must be named at all, it is named by category alone, as in the guide's example:

```
Handled (14) — 6 newsletters, 5 platform notices, 3 sign-in and security codes
```